A production clerk runs the morning report and opens the figures folder to print the daily one-pager, but there is no file for today.

A failed check is one explanation, and Claude's reply is the place to look. In the Claude for Manufacturing plugin, the morning-plant-pulse skill's short Operations page, `operations-short-<site>-<day>.html`, runs a set of checks before anything is written. They include no new numbers, no draft wording, the decision order, and the Month view on the last day matching the full page's month.

Any failure means no page. The skill then has Claude's reply say that the short page was not written and why. Claude runs `scripts/render_short.py` and reports the result; it does not write the page itself. The clerk reads the stated reason in the reply to learn what stopped today's file.